A web designer has six files open in VS Code and asks Claude in the chat panel, "Which of my open tabs uses the old color palette?" Claude can't list the tabs, so he starts typing out each file name by hand.

One common cause in the Claude Code VS Code extension is the Attach Open File setting. While Attach Open File is off, Claude can't list your open tabs, so he should check that setting and turn it on if he wants Claude to see them.

If the setting is already on, other causes remain. Tab access is also unavailable on Amazon Bedrock, in other sessions that skip feature flags, and when the `claudeProcessWrapper` extension setting is set.